# Questions before switching a BigQuery workload to the self-hosted Agent Proxy

These answers are for a team whose self-hosted Claude Code runners already exist and whose sessions will use a Google Cloud service account key through the self-hosted Agent Proxy, a public beta feature.

**The proxy is running. Can existing runners point at it today?**
They should move onto it only when they are switched to the runner egress rule, which limits what runners reach. Until then, prepare an image that trusts the proxy's certificate authorities, along with the required runner settings.

**What should be reviewed ahead of the switch?**
Look at what Anthropic receives, and how to limit it, before sessions send traffic. Also go over the git and GitHub limits and the paths around the proxy that sessions still have.

**How does the environment secret stay off the runners?**
Use on-demand runners behind the proxy, and never start one on the host of the orchestrator that starts them. Before planning this, find out whether the runners must register directly, as they do for a wrapper script that runs `decode-token`.

**Does the path prefix `/bigquery/v2/projects/<project>/` in our Claude Tag bundle confine jobs to that project's data?**
No. The bundle's prefix checks the project in the URL and nothing in the request body, where a job names its tables and buckets. The job can read anything the service account can read, and write to any dataset or bucket that gives the account write access, including one that belongs to another organization.

**What does confine them?**
Per-dataset and per-bucket grants do, with write access only where sessions must write. Add VPC Service Controls against exports and writes outside your projects, because even a read-only role like BigQuery Data Viewer allows exports. If sessions run no jobs or queries, withhold BigQuery Job User and every other job-creating role.